`SSL connect error` is a failure that R can show when Claude Science (beta, on paid Claude plans) runs code on your own compute, meaning a server, lab machine, or cluster that you connected. The site being contacted may use outdated encryption, and updating it is a job for that site's admin. In the meantime, ask Claude to fetch the file through R's `curl` package with two options changed:

```
Download the file with R's curl package, with ssl_cipher_list and ssl_ec_curves set to "DEFAULT".
```